**`client.beta.agents.create` for a research agent (Claude Managed Agents, Python)**

`client.beta.agents.create` defines an agent in the Claude Managed Agents beta. The call below builds a researcher with high effort and the web search and web fetch tools from `agent_toolset_20260401`. Using `effort` requires `anthropic>=0.118.0`, and a level that the chosen model does not accept is rejected at create time.

```python
import anthropic

client = anthropic.Anthropic()
MODEL = "claude-sonnet-5-5"
RESEARCHER_SYSTEM = "You research US middle school science standards."

standards_researcher = client.beta.agents.create(
    name="standards_researcher",
    description="Finds the NGSS standards and documented misconceptions for a science topic.",
    model={"id": MODEL, "effort": "high"},
    system=RESEARCHER_SYSTEM,
    tools=[
        {
            "type": "agent_toolset_20260401",
            "configs": [{"name": "web_search"}, {"name": "web_fetch"}],
        }
    ],
    betas=["managed-agents-2026-04-01"],
)
```